You may be watching Claude or a subagent work on a local Claude Code task from claude.ai/code or the Desktop app when the link to your computer drops. The screen you're on can't tell you whether the work stopped or is continuing, so the place to check is Claude Code on the computer that hosts the Remote Control session. This loss of contact is reported either as **Remote Control disconnected** or as a **Can't reach** message, and the two carry the same meaning.